Hundreds of papers covered in hours, where the job would otherwise take weeks, is the time saving that Anthropic claims for literature work with Claude. Drawing on PubMed, bioRxiv and proprietary databases, Claude brings findings together, points out contradictions, and proposes hypotheses that can be tested, with citations that can be verified. Anthropic's life sciences page lists this use of Claude under the name research synthesis.